**The `advisor` setting in a Managed Agents `multiagent` block**

`advisor` is the setting inside an agent's `multiagent` block that gives a Claude Managed Agents agent an advisor, meaning a higher-intelligence model that the working (executor) model consults for strategic guidance. This differs from the Messages API, where the beta advisor tool is added to the request's `tools` as an entry of type `advisor_20260301`. Managed Agents provides neither a `max_uses` option nor a `max_tokens` option for the advisor.